**Q: I've run L&D programs for years and I like a competency checklist. Where's the official list of AI skills employees need under Claude Academy's framework?**

No fixed list of skills exists in that framework. The tutorial "Building AI-fluent organizations" defines skills as someone's ability to complete complex tasks with AI. You observe that ability as task success, meaning how often the task comes out right. What stays fixed is the goal, which is that the task succeeds. To gauge skill on a team, look at whether people's demanding tasks with AI come out right and how often, rather than ticking off named competencies.